**Q: I was debugging slowly, took a coffee break after Zoom redirected back with a code, and the token exchange failed with 4733. Later I saw 4734. What happened?**

The break probably caused the first one. According to the zoom-oauth skill in the Zoom plugin, error 4733 is "Code is expired": Zoom authorization codes expire in 5 minutes, and once that happens you have to restart the flow. Error 4734 is "Invalid authorization code", and the listed solution is to regenerate the authorization code. Both errors concern the authorization code, the value the app exchanges for an access token, so either way you need a new code and should exchange it within 5 minutes.